**I picked the right folder, yet a session that I know exists on the host isn't in the `/resume` list of my Claude Desktop SSH session. Where could it be?**

Two causes are worth checking once the folder is ruled out. First, Claude Desktop may already have that session for this host. Look in the sidebar and among the archived sessions, because a session in either place can be missing from the `/resume` list. Second, a program may have started the session, for example with `claude -p`, and that can also keep a saved session out of the list.